An IT administrator at a manufacturing company has spent a year getting staff to tag their documents with Microsoft's labels that mark how sensitive each file is. The company is now evaluating Claude for all employees, and she has been asked whether that labeling system is supported.

It is supported on the Enterprise offering. Claude Enterprise supports Microsoft Purview sensitivity labels, also referred to by the abbreviation MIP. Anthropic lists this among its security and compliance resources under the title "Claude Enterprise supports Microsoft Purview sensitivity labels (MIP)."

When she reports back, the precise answer names both products: the plan is Claude Enterprise, and the labels are Microsoft Purview sensitivity labels. The support is stated for Claude Enterprise, so that is the offering her evaluation should cover.